# Cold Outreach and Enterprise Proposals Compared in Brand Voice

Brand Voice, Tribe AI's plugin for Claude Cowork, holds that a brand's voice (its personality, values and identity) never changes with channel, audience or content type. Tone, meaning formality, energy and technical depth, does change. The plugin's `voice-constant-tone-flexes.md` reference shows both at work in two worked examples, a cold outreach email and an enterprise proposal.

| | Cold outreach email | Enterprise proposal |
|---|---|---|
| Voice constants active | Confident, Direct, Approachable | Data-driven, Confident, Innovative |
| Formality | Medium | High |
| Energy | High | Medium |
| Technical depth | Low | High |
| Key principle | "Hook fast, earn attention" | "ROI and precision" |

The tone settings and principles match the plugin's Tone-by-Context Matrix, the table that sets all three tone dimensions for each content type.

Confident is active in both pieces. In the email it means leading with a strong value claim, and in the proposal it means strong positioning without hedging. The email also gets to the point in sentence one and speaks of outcomes, not features. The proposal backs every claim with evidence and includes detailed implementation and specs.

The attribute names come from the reference's sample "We Are / We Are Not" table, which pairs each trait with a boundary, such as Confident versus Arrogant and Direct versus Blunt or aggressive. That table is only an illustration. The brand-voice-enforcement skill tells Claude to enforce the table found in the user's own brand guidelines.